People who want to discover expert learning content on technical and professional skills while working in Claude have a marketplace plugin made for that purpose. It links Claude to a catalog of skills development resources, which its listing calls extensive and high-quality. The catalog belongs to O'Reilly, and the plugin appears in the Claude marketplace under the name O'Reilly.